A veteran paint-line inspector says the colour is off on a panel, but she has no instrument reading to back it up and worries the remark will be dismissed. The ncr-writeup skill in Anthropic's Claude for Manufacturing plugin takes it seriously. It treats remarks like "The surface looks wrong," "It sounded rough" and "The colour is off" as real observations that are often correct, because an experienced inspector's eye is genuine evidence.

For such a subjective finding, Claude captures it as observed, states explicitly that no measurable requirement was cited, and sets this flag:

```
is_subjective: true
```

Her observation about the panel goes into the record as she made it, clearly marked as resting on judgment with no measurable requirement behind it.